**Q: Claude's Home tab in Slack says "Claude in Slack is not available for your organization", and my DMs say the same. I belong to two Claude organizations. Can I fix this myself?**

Possibly. In a DM or on Claude's **Home** tab, that Claude Tag message is about the organization your own Claude account is connected to, and it means that organization has a restricted compliance configuration, such as Zero Data Retention (ZDR). If your other Claude organization doesn't have such a configuration, click **Disconnect** on Claude's Home tab, then reconnect with that organization active. If the organization you're connected to is the one you intend to use, no setting lifts the restriction, and questions go to your account team.